The finance director of a machinery maker has two questions about her listed competitors. How much in sales does each generate from the assets it holds, and how heavily does each borrow relative to its owners' stake? The comps-analysis skill in Anthropic's financial-services repository teaches Claude to benchmark companies against their peers, and its list of common ratio formulas covers both questions:

```excel
Asset Turnover = Revenue / Total Assets
Debt/Equity = Total Debt / Shareholders' Equity
```

Asset Turnover divides revenue by total assets, which addresses the question about sales. Debt/Equity divides total debt by shareholders' equity, which addresses the question about borrowing. Asset Turnover also appears among the skill's optional metrics for manufacturing companies, together with Inventory Turns and Backlog. The skill says such industry-specific additions belong in the analysis only if they are critical to it.